Graduation is near for Mei, a psychology major juggling final papers and job applications. She worries that AI help will hollow out her learning and make her cover letters sound like everyone else's.

Claude Academy's AI Fluency for Students course addresses both concerns. Along with the 4Ds, its framework for effective, efficient, ethical and safe AI interactions, the course leaves learners with three things:

- An approach to AI-augmented learning that enhances rather than replaces their own talent, effort and education.
- An approach to AI-augmented career thinking and job seeking that maintains authenticity while helping them communicate their unique experiences more effectively.
- A personal AI policy that reflects their individual values.

Mei can apply the first to her papers and the second to her applications. She develops the third in the exercise of Lesson 5, "Being the human in the loop."